A cinema chain's chatbot, running on Claude Opus 5.6, is asked, "What time is the new thriller on downtown, and at the mall?" The developer's loop reads the first `get_showtimes` request in the response, runs it, replies, and ignores the second request for the mall location.

The loop assumes one tool call per response, but a single Claude API response can request several. Each request arrives as a `tool_use` block containing the input for that call. The app should handle them like this:

1. Collect every `tool_use` block in the response.
2. Execute each call with its own input, here once for downtown and once for the mall.
3. Put all the `tool_result` entries into a single `user` message.
4. Send that message to continue the conversation.

The conversation continues only after every call has been handled, and the results are not split across separate messages.